**Finding the right folder in the Agent SDK Workshop**

A participant learning the Python Claude Agent SDK through `anthropics/agent-sdk-workshop` can go from a goal to a directory. To watch a single agent improve over four stages, the place is `01-guided-demo/`. Building an agent for a chosen use case out of ready-made tools and sub-agents happens in `02-breakouts/`. Anyone who finishes early and wants to add custom tools, sub-agents or breakouts will find recipes in `extend/`. For a cheat sheet, answers to frequent questions or troubleshooting help, the directory is `docs/`.